**Questions and answers about Didit in the Claude marketplace**

**What is Didit?**
It is a plugin that the Claude marketplace presents as a way to "verify identities, screen for fraud, and monitor transactions in natural language." Its listing says that the Didit MCP server, where MCP means Model Context Protocol, gives Claude access to a complete identity and fraud stack over natural language.

**Does it verify businesses as well as people?**
According to the listing, it does. Business verification uses registry lookups, beneficial owners and officer data.

**Under whose account do actions run?**
The listing states that every action runs as the authenticated user, and that each action respects the roles and permissions which that user already has in Didit.

**How wide is the coverage, and is any use free?**
The figures claimed in the listing are 220+ countries, 14,000+ document types and 48+ languages. It also offers 500 free verifications every month.

**Are there tools for alerts, branding and logs?**
The tool list includes `didit_alert_configure` and `didit_alert_list` for alerts, and `didit_branding_get` and `didit_branding_update` for branding. It also names `didit_audit_log_list`, `didit_analytics` and `didit_context_get`.